**Q: Which skills come with Law Student for Claude?**

The Claude marketplace page for the Law Student plugin lists six skills under its heading for what's included:

- `bar-prep-questions` supplies MBE (Multistate Bar Examination) or essay questions for bar study.
- `case-brief` briefs a case in the format the student prefers.
- `cold-call-prep` predicts and drills a professor's likely questions before class.
- `cold-start-interview` gathers information about the student and their study materials.
- `customize` changes one part of the study profile without repeating that interview.
- `exam-forecast` looks for patterns in a professor's past exams.